A fitness studio shows upcoming online classes on its website. When an instructor removes a class from Zoom, the listing lingers, and the studio's web developer wants it taken down automatically.

The Zoom WebSocket event `meeting.deleted` is triggered when a meeting is deleted. In the WebSockets event reference of the partner-built Zoom plugin (in Anthropic's knowledge-work-plugins repository), its sample is brief:

```json
{
  "event": "meeting.deleted",
  "payload": {
    "account_id": "abcD3ojkdbjfg",
    "object": {
      "id": 1234567890,
      "uuid": "abcdefgh-1234-5678-abcd-1234567890ab",
      "host_id": "xyz789"
    }
  }
}
```

The sample's `payload.object`, the event-specific part, has only `id`, `uuid` and `host_id`. It shows no title or start time, so the developer plans to find the listing by identifier rather than by class name. The sample for `meeting.created`, triggered when a meeting is scheduled, also carries `id` and `uuid`, which he can save with each listing.